**Reaching an added directory's skill when the name is taken**

Say your project has a `verify` skill and you start Claude Code with `--add-dir ../cli`, a directory that has its own `verify` skill. Typing `/verify` gives you the project's version. The copy in `../cli` remains reachable as `/cli:verify`, which is also how it appears in the `/` menu. Claude Code adds such a prefix when an added directory's skill folder shares its name with an enterprise, personal, or project skill, or with a skill in an earlier added directory. The general form, `/<prefix>:<skill-name>`, needs Claude Code v2.1.309 or later.